`BasicConstraints` on your own certificate authority (CA) certificate for a Claude Enterprise MCP tunnel must be set to `CA:TRUE`, and the extension must be marked critical. Two more extensions are required alongside it. `KeyUsage` must include `keyCertSign`, and `SubjectKeyIdentifier` must be present. These three rules aren't limited to one certificate option, so they hold under "Your own CA" and under "Your own server certificate".